The nextflow-development skill in Anthropic's Bio-Research plugin gives an R pattern for downstream analysis of nf-core/rnaseq 3.22.2 output. It loads DESeq2, reads the raw count table, builds a `coldata` data frame with a `condition` factor, rounds the counts while creating the dataset, runs `DESeq`, and extracts results for treatment and control.

```r
library(DESeq2)
counts <- read.delim("salmon.merged.gene_counts.tsv", row.names=1)
coldata <- data.frame(
    condition = factor(c("control", "control", "treatment", "treatment"))
)
dds <- DESeqDataSetFromMatrix(
    countData = round(counts),
    colData = coldata,
    design = ~ condition
)
dds <- DESeq(dds)
res <- results(dds, contrast = c("condition", "treatment", "control"))
```